An ungrouped call to Get Artifact Activity in the Claude API (beta) needs no paging loop: every row arrives in one response and the cursor field is null. Breaking results out by product, member or RBAC group with `group_by[]` multiplies the rows, and only those queries paginate. To continue such a query on `GET /v1/organizations/analytics/artifacts`, copy the opaque `next_page` string from the last response into the `page` parameter, which is not valid without `group_by[]`.

```text
group_by[]=product
page={next_page value from the previous response}
```